Must a schema for Claude's JSON be flat? No. A field such as `metadata` can itself be an object with its own `request_id`, and `errors` can list objects that each carry a `code` and a `detail`. For structured outputs in the Anthropic Python SDK, each inner object becomes its own Pydantic `BaseModel`, and the outer class is the one passed as `output_format` to `client.messages.parse()`.

```python
from pydantic import BaseModel

client = Anthropic()


class Metadata(BaseModel):
    request_id: str


class APIError(BaseModel):
    code: str
    detail: str


class Payload(BaseModel):
    message: str


class APIResponse(BaseModel):
    status: str
    data: Payload
    errors: list[APIError] | None = None
    metadata: Metadata


response = client.messages.parse(
    model="claude-opus-5-6",
    max_tokens=1024,
    output_format=APIResponse,
    messages=[
        {
            "role": "user",
            "content": "Write an API response: request req_2abc3def succeeded.",
        }
    ],
)
```